**Verifying both results and restraint after an agent run**

Success for an agent includes what it avoided as well as what it produced. After a Claude agent completes an eval task in a disposable workspace, a script can confirm the positive side: passing tests, a diff that applies without trouble, and the files, rows or values that should now exist. It can also confirm restraint, meaning off-limits areas were left alone and the number of steps and tool calls remained inside the budget. Together these make up programmatic end-state grading.